**Which `environment_variable` credentials to replace**

`environment_variable` credentials need a review if your self-hosted Claude Managed Agents deployment uses the egress gateway. Two value patterns are affected: `%25` anywhere in the value, and `%2` at its very end. Sandbox code could read such values. Hold the replacement until every egress gateway has been upgraded, because new values issued earlier could be exposed as well.